Keeping a Claude Opus 5.6 agent at standard speed in Claude Managed Agents takes one edit to the agent's configuration: delete the fast mode setting from the object that describes the agent's model. The field to delete is `speed`, and the object that holds it is `model`. Developers working in C# or Go will find both capitalized, as `Speed` inside `Model`.